**Choosing a name for an imported MCP server**

Letters, numbers, hyphens, and underscores are the characters to use when naming an MCP (Model Context Protocol) server that you add to Claude Code from another client's configuration. Look at the entry's key inside the `mcpServers` block. A key that already sticks to those characters is the server name as it stands. A key such as `my server`, which contains a space, needs a substitute like `my-server`, given as the first argument to `claude mcp add-json`:

```bash
claude mcp add-json my-server '{"command":"npx","args":["-y","<MCP_SERVER_PACKAGE>"]}'
```